If the problem with a Claude API application is that responses arrive too slowly and the bill is not the limiting factor, the cost workflow started by `/claude-api cost-optimize` is aimed at the wrong target. It optimizes dollars, and some of its levers make responses slower. A companion workflow exists for the case where response time is the constraint, and its name is `latency-optimize`.